The narrative arc in Phase 2 of Skill 8 (Integration and Synthesis), within the Bio-Research plugin's scientific-problem-selection skill, is a five-part story structure for a research project. Setting covers what is known, the gap or opportunity, and why it matters. Problem Statement comes next. Your Approach covers what is novel and how the optimization function from Skill 3 (the impact assessment step) shapes the approach. Strategy covers fixed vs. floating parameters, decision points, risk mitigation and adversity contingencies. Why You covers competitive advantage, lab expertise, passion and alignment, and timeline and resources.